**A missing review case may still exist**

A developer who requests a compliance review case (a record of an organization's messages flagged by Anthropic for review) and gets a 404 from the Claude API can't conclude that no such case exists. The case might be out of reach of the API key that made the request, or Anthropic might not have sent it. Both produce a 404 that matches the one for a nonexistent case. This is how the beta Get Review Case endpoint, `GET /v1/compliance/review/cases/{case_id}`, behaves.